**Allowing several organizations in a Claude Desktop configuration profile for Mac**

To let managed Macs sign in to Claude Desktop with any of several organizations, administrators on Team or Enterprise plans edit the MDM configuration profile for `com.anthropic.claudefordesktop`, the preference domain the app reads. The organization UUIDs are written as JSON text and placed inside a single `<string>` element:

```xml
<key>forceLoginOrgUUID</key>
<string>["<uuid-1>","<uuid-2>"]</string>
```

The entry sets the `forceLoginOrgUUID` policy key, under which login fails for an account that belongs to neither listed organization.